**Q: My Claude export arrived as several ZIP files. I was going to extract them all into one directory. Any reason not to?**

Yes: files that share a name may overwrite each other, so give every ZIP file its own folder. A Claude data export can contain multiple ZIPs for two reasons. Some newer chats may be packaged in a separate ZIP file, and a large export may spread its list of artifacts over several ZIP files, whose parts can overwrite one another. Be aware too that in those separately packaged newer chats, long tool results may be shortened and some details may be left out.